`/hookify` is the main command of hookify, a plugin in Anthropic's GitHub repository anthropics/claude-plugins-official. It creates hook rules that prevent unwanted behaviors. Those rules come from one of two places: an analysis of the conversation, or explicit instructions from the user. The command accepts an optional argument that names a specific behavior to address, as in this example from the plugin's README:

```
/hookify Don't use console.log in TypeScript files
```